**Reusing just the key and roles for a second Anthropic organization**

*We run two Anthropic organizations. I'd make a fresh S3 bucket for the second, but share the encryption key and roles from the first. Fine?*

Don't plan on it once the first bucket has been used. In customer-owned storage for Enterprise Frontier Safeguards (EFS, in beta), first use ties four things to that Anthropic organization: the bucket, its name, its key, and its roles. Treat the tie as permanent, and don't expect another organization to use any of them for customer-owned storage.

First use happens in the Claude Console when you select the bucket for a workspace and save, or when you create a workspace with it. In the Admin API, it's the first attach request that succeeds.